"Never send without the confirm. Not on a cadence. Not in a batch. Not because it was sent yesterday." This instruction governs all Slack traffic about policy gaps in Anthropic's claude-for-legal regulatory-legal plugin, including status reports, bulk notifications, overdue reminders and assignment notices. Before anything leaves, Claude is directed to preview exactly what will be sent and how many people will get it, and to proceed only on the user's explicit yes. The rule, headed "Per-send confirmation — no exceptions", belongs to the gap-surfacer skill.